Thousands of requests per second is the rate at which AI-powered attacks now operate, according to a Claude customer case study, and human security operations center (SOC) teams cannot keep up with it. Answering such attacks meant giving every signal, critical or not, the depth a senior analyst would apply, while working with incomplete information across thousands of customer environments that differ from one another. That was the challenge facing eSentire, the managed detection and response company that built its Atlas investigations on Claude.